Jonas is building an application for a brewery on top of an existing SAP HANA table. He would rather not write the data model definition by hand, and he needs sample records to try his code against.

Developer tools, one of eight capability categories in the SAP HANA CLI plugin for Claude Code, address both needs. The category covers four things: CDS generation, code templates, test data and HDI container management. CDS generation produces a CDS entity definition for a table, and the plugin's Claude marketplace listing shows the matching request: "Generate a CDS entity definition for my table". The test data tools relate to his need for sample records. To use any of them, Jonas installs the plugin, configures his SAP HANA connection credentials, and asks Claude in natural language. The plugin works with SAP HANA Cloud and on-premise databases alike.